The advisor strategy, in which a smaller Claude model escalates hard decisions to a frontier model, can be turned on in three places:

- In a Claude API request, by adding the advisor tool, which is a beta feature.
- On Claude Managed Agents, by giving the session an advisor.
- In Claude Code, through the advisor tool.

Wherever it is enabled, the advisor can help only when the model running the loop consults it.